SEP-2149, the Model Context Protocol (MCP) group governance SEP created 2025-01-15, divided the charter work for existing groups between two roles during its 8-week transition. Leads, who head Working Groups, and Facilitators, who head Interest Groups, were responsible for drafting their group's charter. Core Maintainers, an org-wide role on the MCP contributor ladder, reviewed and approved the charters of both group types.